Mateo is writing his first automatic check for a team repo. It should look only at the file Claude just changed, but he has no idea how the script learns which file that was. His stopgap is to scan every file on every edit.

A Claude Code hook, a command registered in `.claude/settings.json` to run on matching actions, can read the path directly. For a `PostToolUse` hook with the matcher `Edit|Write`, the path of the edited file is in the `.tool_input.file_path` field, which the script extracts with jq:

```bash
#!/bin/bash
file=$(jq -er '.tool_input.file_path')
```

From there `$file` holds the path, and the rest of the script can work on that one file. This suits build-phase hooks, which should be fast and scoped to the file that changed. The script depends on jq, so Mateo should also handle the case where jq is missing or fails.